Yuki is retiring an option in the Anthropic Python SDK and has to decide what happens to people who still pass it: a warning, or an outright error. An error feels cleaner to her.

The CLAUDE.md guide in anthropics/anthropic-sdk-python makes the warning the normal path. A parameter retired before a major version keeps working and emits a `DeprecationWarning`. Raising instead of warning is reserved for the case where the old behaviour can't be honoured at all.

The guide's example is `reject_unrestricted_paths` in `lib/tools/_deprecations.py`. It raises `TypeError`, because neither of the behaviours that the flag used to choose between exists any more. Its message says what to pass instead.

Yuki's test is therefore whether her option's old behaviour can still be delivered. If it can, she keeps it working and warns.